Cleaning up an inherited repository, Elena finds a line that her predecessor added to keep co-author credits out of the git history, and she can't tell whether it still does anything:

```json
{
  "includeCoAuthoredBy": false
}
```

It does. `includeCoAuthoredBy` is a Claude Code Boolean setting, valid in any settings file, with a default of `true`. Claude Code still honors `false`, which omits both the commit trailer and the pull request attribution text. The exception is when `attribution` sets `commit` or `pr`; then the `attribution` rules apply and the old key is ignored.

The key has been deprecated since v2.0.62, when `attribution` replaced it, and new configurations should set `attribution`. Elena can replace the line with empty strings, which remove the same two pieces of text:

```json
{
  "attribution": {
    "commit": "",
    "pr": ""
  }
}
```